Reviewers' verdicts on business rules change what a rewritten module is tested against in Anthropic's Code Modernization plugin. The rules live in `BUSINESS_RULES.md` and the verdicts in `analysis/$system/RULE_REVIEWS.json`, where `$system` is the system's name. If a P0 rule carries `discuss`, it must be resolved at the plan approval stage, ahead of coding. If a rule carries `wrong`, it cannot serve as the test oracle; the reviewer's note supplies the correct behavior, and Claude asks when the note is silent. The `modernize-transform` command applies these verdicts in Step 0.